**Prompt verdict timeout (ms)**, a setting of Inference hooks in Claude Enterprise, stays editable while the **Check prompts and tool calls** switch is off. The reason is that two other things rely on it: **Test connection**, which sends a synthetic test prompt to the AI security server that returns allow or deny verdicts, and the recovery checks sent after the circuit breaker trips. File checks, which are in beta, don't share this value, because they have a timeout of their own.